**Q: We're planning two things for one private MCP server: staff chatting with it in claude.ai, and a backend job calling it through the Messages API. Is that one tunnel or two?**

Two. In Claude Enterprise, an MCP tunnel lets your organization add a private Model Context Protocol (MCP) server as a custom connector, and your members then use that server from claude.ai. That covers the staff side of your plan. The backend job is a different setup: reaching the server from the Messages API, or from Claude Managed Agents, takes a separate MCP tunnel on Claude Platform. For the claude.ai side, you need the Enterprise plan, and Anthropic has to turn tunnels on for your organization first.